**We removed some users before exporting. Is their data missing from the export?**

*We're closing out Claude Enterprise after moving to Claude Desktop on our cloud provider, and a colleague already removed a batch of users. Did we just lose their history from our final export?*

No. A removed user's data is still included in the Primary Owner's exports.

As you wind down Claude Enterprise, run two final exports: an organization export and an audit log export. Only the Primary Owner can run an organization export, and its download link expires after 24 hours and may work only once, so download the file right away. Finish both exports before you shorten any data retention period, and keep admin access past the cutoff date so you can run them.